**If I pick a permission mode for one repo in Claude Desktop's Code tab, does it become the default for my whole machine? It used to.**

Not anymore. Claude Desktop v1.26832.0 (2026-08-06) changed permission-mode picks in Code so that they apply to the folder where you made them. Before that release, a pick became a machine-wide default, which is the behavior you remember. With v1.26832.0, choosing a mode while working in one project folder no longer sets the default for your other folders. If you want the same permission mode in a second folder, pick it in that folder too.